The manager of a neighborhood bike repair shop wants to know how many people phone the shop or ask for directions after seeing it on Google, and which words they searched. The `google-business-profile` skill in the Windsor.ai for Organic Traffic plugin for Claude covers this. Working with Google Business Profile through Windsor.ai, it handles location views, clicks, calls, direction requests and search keywords. The same skill extends to reviews and ratings, local posts and photos, and confirmed changes. With the plugin added from the Claude marketplace and the shop's Google Business Profile connected, the manager can ask Claude about calls and direction requests for the location, then follow up about search keywords or the shop's ratings, all of which fall under that one skill.